**Is there a cap on linked cloud accounts, and who raises it? I was only re-granting access to an existing account when the portal complained about a limit.**

Yes, there is a cap. Anthropic's Verification Portal limits the number of accounts that an organization can link on each cloud, and "Account limit reached" means that your organization already has the maximum on the cloud that you selected. To link more, contact your account team or Anthropic support.

Your case is slightly different, because you aren't adding an account. If the message appears after you click **Next** while granting access again to an account that's already linked, as you would after a refresh says "Couldn't verify access", contact Anthropic support and tell them that the account is already linked.